Under `limits.max_live_subagent_threads`, a subagent thread counts from the time a session holds it until the thread is archived or terminated. Going idle doesn't release it. On a self-hosted Claude Managed Agents server, this per-session limit defaults to `25` and accepts values from `1` to `4000`, and its environment variable is `CMA_LIMITS__MAX_LIVE_SUBAGENT_THREADS`. An agent whose session has reached the limit can't start another subagent.